**I always assumed that whatever Claude learns inside a project stays locked in that project. Is that right?**

Only half right. New memory that forms while you work in a Claude project is saved to that project. It isn't automatically locked in, though: if you have memory turned on, Claude can also reference it in chats outside of projects. A detail remembered in your trip-planning project could therefore come up in an ordinary standalone chat.

The exception is a project where you have turned off "Use account memory," a setting found under **Memory** on the project's page. With that setting off, the project's memory stays fully separate from your chats outside of projects.